**Get Tunnel, List Tunnels and Archive Tunnel**

Get Tunnel, List Tunnels and Archive Tunnel are three endpoints of the Claude Tunnels API, which is in research preview and may change without a deprecation period. The first two use GET and the third uses POST, with `{tunnel_id}` standing for the tunnel's ID:

```text
Get Tunnel      GET  /v1/tunnels/{tunnel_id}
List Tunnels    GET  /v1/tunnels
Archive Tunnel  POST /v1/tunnels/{tunnel_id}/archive
```

All three require the `anthropic-beta: mcp-tunnels-2026-06-22` header.